**Organization settings > Connectors** in claude.ai, at https://claude.ai/admin-settings/connectors, is where removal of a Claude Enterprise MCP tunnel begins. An Owner (Owner or Primary Owner) removes each custom connector there that points at the tunnel domain. This is the first of four steps, and it must be finished before the tunnel stack is stopped.